**Hiding an already loaded tool by flipping a flag**

To slim down a long conversation, an engineer might mark a loaded tool as deferred, or go further and defer all of them. Neither step is safe on the Claude API. For models with preserved thinking, the prefix check tests whether what came before a thinking block has changed, and it treats the flipped flag, in either direction, as an edit to `tools`. A request in which no tool is left undeferred can separately be rejected with a 400 error. The flag in question, which that error also names, is `defer_loading`.